# What a model switch does to preserved thinking on the Claude API

Preserved thinking lets a Claude conversation reuse earlier reasoning by replaying `thinking` blocks. Each block's `signature` records the model that produced it and the conversation before it. On replay the Claude API runs two checks in order. The *model check* asks whether the current model reads blocks from the producing model. The *prefix check* then asks whether the conversation before the block is unchanged.

When a harness, meaning the application code that assembles requests, routes a turn to a model that cannot read those blocks, the API drops them and reports `model_binding_mismatch` entries on that model's turns. Nothing in the history was edited. The reasoning is missing because of where the turn was routed, so these drops belong in their own tally, apart from prefix breaks.

Because the API already leaves out whatever the current model cannot read, the harness has little to do at a switch. It sends every model the same `messages` array with thinking blocks intact, and it keeps the beta header and the `block_binding` field in the request. The `block_binding` object is accepted wherever the request's `thinking` type allows it; on every model that runs the check, that type is `adaptive`. One exception applies to `messages`: a model that does not accept `role: "system"` messages gets requests without them.

Removing thinking blocks at the switch turns a routing effect into a harness bug. Stripping them, or reconstructing the history from what each model was shown, is an ordinary prefix break, labeled `predecessor_missing` when blocks disappear from the middle. The damage is also permanent: when the conversation comes back to the model that produced the reasoning, that reasoning is gone for good.